Hookify's `/hookify` command file, in Anthropic's claude-plugins-official repository, includes a checklist for a rule that does not trigger after creation. It says to verify that the file is in the project's `.claude/` rather than the plugin's, check the file with the Read tool to ensure the pattern is correct, test the pattern, and verify that the frontmatter contains this line:

```markdown
enabled: true
```

It also notes that rules work immediately and need no restart.